A dialog has popped up in the background Claude Code session that Lucia is attached to, and she wants to step out without answering it yet. She presses `←` to leave, but the dialog has focus and nothing happens.

`Ctrl+Z` is the key for this case. It also detaches from an attached background session, and it's the one to use when a dialog has focus and isn't responding to `←`. It differs from `←` in where it takes you: back to where you started. If Lucia attached from agent view, the research-preview session list opened with `claude agents`, she lands in agent view again. If she ran `claude attach` from her shell, she returns to her shell. In both cases the session itself keeps running in the background.